Ravi wrote a reporting script that prints which Claude model each of his research lab's agents on Amazon Bedrock uses. He assumed that the model would be a plain string, and his output now shows a whole block of JSON in that column.

The example response of the Get Agent (Amazon Bedrock) endpoint in the Claude API beta, `GET /anthropic/v1/agents/{agent_id}`, explains the symptom. There the `model` field of the Managed Agents agent is an object with four keys:

```json
"model": {
  "id": "us.anthropic.claude-sonnet-5-5",
  "effort": {
    "type": "low"
  },
  "inference_geo": "inference_geo",
  "speed": "standard"
}
```

The model identifier is in `id`, here `us.anthropic.claude-sonnet-5-5`. The `effort` value is itself an object, `{"type": "low"}`, while `speed` is the string `standard`. Ravi changes his script to print `id` from inside `model`.